Sam, an engineering manager, asked Claude in Slack to file a bug through his own tracker connection and chose **Allow with review**. He disliked the write-up when Claude showed it to him, then discovered the ticket already existed.

In Claude Tag, review controls what posts to the channel. Reviewing a result from a personal connector, a tool on a member's own claude.ai account, doesn't undo what Claude already did, such as creating a ticket.

The control that comes before the action is a tool permission. An Owner opens **Organization settings > Connectors** at `claude.ai/admin-settings/connectors` and sets the ticket-creating tool to **Always ask**. Claude then asks before each use of that tool. The Owner should weigh the reach of this change, because it applies wherever members use the connector in Claude, as well as in Slack.